`permissions.blockReadsExemptPaths` is a Claude Code setting, requiring v2.1.315 or later, that lists folders or files to exempt from the `blockReadsOutsideWorkingDirectories` block, which otherwise makes Claude's file tools refuse reads outside your working directories. An exempt path doesn't become a working directory. When the file tools read it, your permission rules and permission mode decide what happens. The exemption has no bearing on sandboxed commands, whose read access stays as it was.